**Q: One-shot `claude -p` runs in a script. How do I tag them to a claude.ai Project for usage reports?**

Set the `CLAUDE_CODE_ATTRIBUTION_PROJECT` environment variable to the Project's ID before you start Claude Code:

```bash
export CLAUDE_CODE_ATTRIBUTION_PROJECT=4b1d7e2a-9c3f-4e8a-b6d1-2f5a7c9e0b13
```

Then launch your `claude -p` run from that shell. The same variable is how you apply a Project to teammates running in split panes.

No startup line naming the Project appears in any `claude -p` run, so check the ID against the Project's address yourself. Reporting by Project also needs a Claude Enterprise plan, eligibility for Project tags, and a session that meets the requirements for sending a Project, including a claude.ai account sign-in and direct use of the Anthropic API.